**Streaming params types, Anthropic TypeScript SDK 0.6.0**

The streaming params types in the Anthropic TypeScript SDK (anthropic-sdk-typescript) are the TypeScript type definitions for the parameters of streaming requests. Version 0.6.0, released on 2023-08-12, improved these types. The next release, 0.6.1 on 2023-08-23, made a further change in the same area when it removed a footgun, meaning an easy way to make a mistake, with streaming params.